A poetry-workshop site plans a side-by-side comparison in which several Claude models write at once and their lines appear live. The developer needs an allow-list of model IDs that can deliver output progressively.

Messages API streaming (`"stream": true`) supports these models:

- Haiku: `claude-haiku-5-5`, `claude-haiku-4-5-20251001`
- Sonnet: `claude-sonnet-5-6`, `claude-sonnet-5-5`, `claude-sonnet-5`, `claude-sonnet-4-6`
- Opus: `claude-opus-5-6`, `claude-opus-5-5`, `claude-opus-5`, `claude-opus-4-8`, `claude-opus-4-7`, `claude-opus-4-6`, `claude-opus-4-5-20251101`
- Fable: `claude-fable-5-2`, `claude-fable-5-1`, `claude-fable-5`
- Mythos: `claude-mythos-5-2`, `claude-mythos-5-1`, `claude-mythos-5`, `claude-mythos-preview`

The IDs should be copied exactly, since two of them, `claude-haiku-4-5-20251001` and `claude-opus-4-5-20251101`, end in a date and the rest don't. For a three-column layout, the site could open one streaming request each to `claude-haiku-5-5`, `claude-sonnet-5-6` and `claude-fable-5-2`, all of which are on the supported list.